# Sending events to a Claude Managed Agents session

Claude Managed Agents (beta, header `managed-agents-2026-04-01`) communicates through events. Your application sends `user.*` events to a session, and the session emits events that report its state and the agent's progress. The event that starts the agent's work, or continues it later, is `user.message`. In the Python SDK:

```python
client.beta.sessions.events.send(
    session.id,
    events=[
        {
            "type": "user.message",
            "content": [
                {"type": "text", "text": "Analyze the performance of the sort function in utils.py"},
            ],
        },
    ],
)
```

Each event in the session's history carries a `processed_at` timestamp, which is set when the event finishes processing. For an event you sent, the field stays empty for as long as the event is queued behind earlier ones. The field name and the empty value depend on the SDK language:

| Language | Field | Value while queued |
| --- | --- | --- |
| Default form | `processed_at` | `null` |
| Python, Rust | `processed_at` | `None` |
| Ruby | `processed_at` | `nil` |
| Java | `processedAt` | `Optional.empty()` |
| Go | `ProcessedAt` | `time.Time{}` |
| PHP | `processedAt` | `null` |
| C# | `ProcessedAt` | `null` |

Three event types are exceptions: `user.define_outcome`, `user.custom_tool_result` and `user.tool_result`. These are processed on receipt, so their echoes arrive with the timestamp already filled in.

When the agent stops and waits for input, the session emits `session.status_idle`. The event's `stop_reason.type` gives the cause as `end_turn`, `requires_action` or `budget_reached`. A value of `end_turn` covers two situations: the agent finished its turn, or you interrupted it. In both, the next step is another `user.message` once you have more work for the agent.